**Chat, Cowork, Code in the Claude desktop app: why three?**

They fit different kinds of tasks. The Claude desktop app has Chat, Cowork, and Code, and it supports three shapes of work: working turn by turn, handing work off, and building software. Before you start a task, ask which of those shapes it calls for. Do you want a back-and-forth exchange, do you want to delegate the job, or are you making software? The Claude 101 course on Claude Academy teaches you to tell the three shapes apart and recognize which one a task needs. Cowork requires a paid plan (Pro, Max, Ultra, Team, or Enterprise).